**`scripts/with_server.py` and the webapp-testing method**

`scripts/with_server.py` is the helper script bundled with the webapp-testing skill in Anthropic's anthropics/skills repository. It manages server lifecycle and supports multiple servers. The helper accompanies the skill's main instruction to Claude, which reads: "To test local web applications, write native Python Playwright scripts." Claude therefore writes the browser automation itself in Python, while the helper looks after the servers that the application needs.